**Q: Could someone give me the complete list of places where the Claude Messages API runs? I only know about calling Anthropic directly.**

Calling Anthropic directly through the Claude API is one of seven routes to the Messages API, which gives you direct prompting access to Claude models. The full list is:

- Claude API
- Amazon Bedrock
- Amazon Bedrock (bedrock-runtime)
- Claude Platform on AWS
- Claude Models on Google Cloud (Anthropic managed)
- Claude Models on Google Cloud (Google managed)
- Microsoft Foundry

Each of the seven carries the same support listing for the Messages API: the status is "Available", and the models are "All models".